A Python client for the Model Context Protocol (MCP) that should read a server's resources needs code that does two things: ask the MCP server for the resource, and decide how to handle the reply by looking at its MIME type. Parsing JSON replies calls for the standard `json` module, and passing the URI calls for pydantic's `AnyUrl`, so the file adds these lines:

```python
import json
from pydantic import AnyUrl
```

Both jobs belong in one function that you write on the client, called `read_resource`.